Millions of users across Asia take part in character conversations and creative storytelling powered by Claude. The company delivering these experiences is WRTN, which bundles AI services for consumers in South Korea and Japan and builds on the Claude Platform. In the profile attached to Anthropic's case study about the company, the industry is given as entertainment, the company size as small and the location as Asia Pacific.